A platform engineer plans to add many skills to a Claude Code plugin and worries that all their text will crowd the context window at once. The skill-development skill in Anthropic's plugin-dev toolkit describes the design principle that addresses this, progressive disclosure, a three-level loading system that skills use to manage context efficiently:

1. Metadata, meaning name + description, is always in context and runs to about 100 words.
2. The `SKILL.md` body loads when the skill triggers and is under 5k words.
3. Bundled resources load as Claude needs them.

The third level is described as unlimited, because scripts can be executed without being read into the context window. For the engineer, the part of each skill that is always present is its short metadata, while instructions and bundled files come in only on a trigger or a need.